A support-tools developer builds a transcript viewer for helper agents. One helper changed direction halfway through its work, and the viewer showed no reason, because the note sent to it mid-run never appeared. She had started logging those notes separately and merging them in by hand.

The Claude Agent SDK for TypeScript calls these helpers subagents, and `getSubagentMessages()` returns a subagent's messages. Version 0.3.285 changed it to also return the messages the subagent read while it ran, such as a message sent to it. On that version or later, her viewer gets the note directly and the side log is unnecessary.

Pagination needs a check. The function's `offset` and `limit` count these added rows, so positions saved under an earlier version can point at different messages, and a page can hold fewer of the subagent's own messages.